A genealogy assistant loses names. A user mentions a great-aunt, the app finishes summarizing older chat on another thread, and the great-aunt vanishes from memory. The Python code overwrote the entire history list with the summary, a habit copied from the regular compaction loop, where nothing is added during the wait.

In background compaction on the Claude API (beta header `compact-2026-09-04`, select models), the history grows between sending the compaction request and using its result. The swap therefore counts from the front and replaces only the messages the request held, and only when a summary was really produced:

```python
if summary.stop_reason == "compaction":
    history[:sent] = [{"role": "assistant", "content": summary.content}]
```

Here `sent` is the history's length recorded when the request started, and `summary` is the compaction response. Newer turns, great-aunt included, remain after the block.